**Q: I'm new to this. After I connect Google Docs to Claude, can I just type a document's title and have Claude find it, or ask it to start a brand-new doc?**

For those two tasks you need a second connection. The Google Docs listing in the Claude marketplace says that Claude works on documents you link to. To find documents by name, or to create new ones, the listing tells you to connect Google Drive as well. In practice, Google Docs lets Claude read and edit a document once you have linked to it, for example to summarize it or fix its formatting. Adding Google Drive alongside it covers locating a document by its name and making a new document.